**How can I check that someone who signed up through Claude's dialog box lands in the same account when they use my own login page?**

**Answer:** The connector's test page on claude.ai has a path for this. Log out of your product, return to the test page, click **Test again**, and then pick **Use a different login** instead of **Continue with Claude**. Your login page should appear.

Click your Claude sign-in button there and complete the connection. The expected result is the very account that was created earlier through the dialog box. This check is one step in testing sign-up from your connector, which belongs to the Signing in with Claude beta.